**Briefing for a product manager: why users pay for reasoning they can't see**

Our assistant moved from a model with thinking off by default to Claude Sonnet 5.6 on the Claude API. You asked why the bill grew while the screen shows less activity.

**The bill.** Thinking is Claude's reasoning, and it is charged as output. Claude 5 and later models do it by default, so our unchanged code now pays for it. Engineering will lower effort and compare `usage.output_tokens_details.thinking_tokens` on either side of that change.

**The blank reasoning panel.** What appears there depends on `display`, a field in the `thinking` parameter. Under `"omitted"`, the default for many models, a block has a signature and no text. Under `"summarized"`, it can hold a summary, though Claude Sonnet 5.6 and Claude Opus 5.6 sometimes return an empty block and always send a summary after the reasoning ends.

**The wait.** Two beta features can fill it during a stream. An estimated token count conveys that work is advancing. Thinking titles, requested with `"titles"` as a replacement for summaries, tell the user what Claude is working on. Titles require streaming, and the design must handle blocks that arrive without one.

**The quiet between tool calls.** Some models write progress updates, which are short of a final answer and sit between calls as notes. On those models the notes arrive as thinking blocks that are empty by default, so the agent seems to say nothing until we show the updates.